A pulmonary nurse has been asked to check what an automated tool pulled from a clinic note. She has a few minutes between patients and can't wade through nested data files. She needs to see each extracted item, confirm it and move on.

The clinical-note-extract skill, part of the healthcare plugin in Anthropic's GitHub repository anthropics/healthcare, has a step for her. The skill takes clinical notes and a schema, which is the list of variables to extract, and returns one record per note. Step 4, review output, aims to present that extraction in a form a clinical reviewer can verify line by line in seconds, and then to hand off the structured JSON. The nurse gets a table with one row per variable, each value beside the note text it came from, followed by a completeness count, flags and an offer to save the files.